**What on earth is `claude_project_document_bulk_deletion_audit_truncated`? It turned up in our activity export.**

It tells you that a bulk request to delete documents from a Claude project failed, and that the request named more documents than were individually recorded in the audit log. The Claude Compliance API returns it from `GET /v1/compliance/activities` with three fields of its own:

- `claude_project_id`: tagged ID of the project the bulk deletion targeted, such as "claude_proj_01HX...".
- `requested_count`: the total number of documents the request asked to delete.
- `audited_count`: how many documents received an individual audit record.

Subtract `audited_count` from `requested_count` to learn how many of the requested documents have no individual record. With 50 requested and 20 audited, for instance, 30 lack one.